**I always figured a checker does better when it can see all the working. Isn't that why proof-solving tools show the verifier everything?**

The README of math-olympiad, Anthropic's competition math plugin for Claude Code, takes the opposite view. The problem it sets out to address is that "Self-verification gets fooled." Its explanation is that a verifier that sees the solver's reasoning is biased toward agreement: having read how the solver got there, it leans toward accepting the result. So access to the working is treated as a source of bias. This diagnosis drives the plugin's design, in which the verifier is shown only the clean proof and never the reasoning trace behind it.